`url_too_long` is returned by the Claude API's web fetch tool when a URL exceeds the maximum length of 250 characters. A related code, `invalid_tool_input`, covers input the tool cannot accept, such as a malformed URL or one whose scheme is not HTTP or HTTPS. Between them, the two codes define the basic shape of a fetchable address: well formed, HTTP(S), and no longer than 250 characters.